**Q: Asana API: create a tag, put it on a task, list everything tagged with it. Which calls?**

The asana-api skill in Anthropic's claude-tag-plugins repository documents an endpoint for each step. `POST /tags` creates the tag, with `name` and `workspace` in the body's `data` object. `POST /tasks/{task_gid}/addTag` applies it to a task, and `POST /tasks/{task_gid}/removeTag` takes it off again. Both of those calls expect the tag's gid, Asana's string identifier for the object, in a field called `tag`:

```json
{"data": {"tag": "TAG_GID"}}
```

Finally, `GET /tags/{tag_gid}/tasks` lists the tasks that carry the tag. All of these paths are rooted at `https://app.asana.com/api/1.0`.